The local session endpoints of the Compliance API return transcripts of local sessions, meaning sessions on users' machines. These transcripts are captured while users are signed in with their Claude Enterprise account. The products covered are Cowork, Claude Code, Claude Science, Claude for Microsoft 365, the Claude add-ins for Google Docs, Google Sheets, and Google Slides, and Claude in Chrome.